The same unresponsive MCP server can fail quickly behind one worker and slowly behind another. With self-hosted workers in the Claude Managed Agents beta and no timeout on the MCP client, a TypeScript worker returns an error tool result in about a minute, while a Python or Go worker takes 325 seconds. The gap exists because different mechanisms end the call. TypeScript depends on the MCP SDK's default request timeout, whereas Python and Go depend on the worker's tool call limit.